**After the model asks for tools during MCP sampling, I assumed I could slip in another message first and deliver the tool outputs later. Is that allowed?**

It isn't. When a Model Context Protocol server uses tools in sampling (LLM generation requested through the client), any assistant message containing `ToolUseContent` blocks, the model's tool requests, MUST be followed by a user message made up entirely of `ToolResultContent` blocks, the tool outputs. No other message may come between them. The pairing is by identifier: a tool use with `id: "call_abc123"` needs a result with `toolUseId: "call_abc123"`, and every tool use in the assistant message needs its match.

Sampling is deprecated as of protocol version `2026-07-28`. New implementations SHOULD NOT adopt it, and existing ones SHOULD migrate to direct LLM provider APIs.